**In the Console, saving a workspace with our EFS bucket disabled Anthropic Human Review. I assume attaching via the Admin API does that automatically as well?**

It doesn't. Enterprise Frontier Safeguards (EFS, in beta) requires Anthropic Human Review to be off, and an Admin API attach by itself leaves that setting alone. Set `inference_data_privacy.human_review` to type `disabled` in the workspace update. With the Python SDK:

```python
client = anthropic.Anthropic()

workspace = client.beta.organization.workspaces.update(
    "wrkspc_01JwQvzr7rXLA5AGx3HKfFUJ",
    inference_data_privacy={
        "safeguards_storage": {
            "type": "external",
            "external_storage_id": "estrg_01SDCCSbTxrXDpWc1phhtcfK",
        },
        "human_review": {"type": "disabled"},
    },
    betas=["efs-2026-10-01"],
)
```

If review is still on, the attach can fail with the error code `human_review_on_with_external_storage`, and the fix is the same setting in the same request. Once Anthropic Human Review is off, reviewing the workspace's Safety Cases falls to your own team.